**Q: I've spent months tuning prompts and guardrails for our agent. Am I right that I should revisit them when the underlying model improves?**

Yes. Anthropic's article "Building effective human-agent teams" says it is important to retest tasks as models change and improve. Prompts may need re-wording, and guardrails that used to be helpful may keep a smarter model from pursuing more creative solutions. The article treats the initial tuning like getting to know a new human colleague. Users have to experiment with giving an agent many different tasks so they can learn what it is capable of, how to describe the goal clearly, what skill files it needs, and which prompts work best to elicit a desired behavior.